One address for everything sounds tidy to the developer of a wind-farm operator's turbine-log MCP server. The company's identity provider now has a route named `auth` through an MCP tunnel in Claude Enterprise, so why not use its tunnel address for both the login page and the token call?

Two different callers take part in a sign-in, and a tunnel hostname accepts connections only from Claude, so a technician's browser can't load it. The connector setting **Tunnel OAuth configuration** therefore takes two hostnames:

- **Authorization endpoint** is the `https://` sign-in URL that browsers open, public or on the corporate network, such as `https://sso.example.corp/authorize`. It can't be under `tunnel.anthropic.com`.
- **Token endpoint** is called by Claude and normally sits on the route's tunnel hostname, such as `https://auth.abc123.tunnel.anthropic.com/oauth/token`.

The developer copies each path, like `/oauth/token`, unchanged from the authorization server's metadata.